**Decision guide: is this an Anthropic SDK span or a Claude API span?**

OpenTelemetry data from a Claude application can include SDK spans, emitted by the Anthropic SDK, and API spans, emitted by the Claude API. The following checks separate them.

**Start with the service or scope.** If `service.name` is `claude-platform` and the instrumentation scope is `com.anthropic.claude-platform`, the Claude API emitted the span. If the service name is your application's own and the scope is `com.anthropic.sdk.<language>` or `com.anthropic.sdk.cli`, the SDK emitted it. A cloud platform's client adds `.<platform>` to that scope, and the scope includes the package's version.

**Use span kind only with care.** `SERVER` points to the API's span for a request. `CLIENT` is ambiguous, because it marks both the SDK's span for a request and the API's MCP client spans. Both emitters use `INTERNAL` for everything else.

**When you need the host or full URL,** know which span has it. Request spans describe the URL with `server.address`, `server.port`, `url.scheme`, `url.path`, `url.query` and `url.full`. The port falls back to the scheme's default when the URL names none. The query holds only parameters that the endpoint defines and is absent when there are none. API spans for requests sent through a cloud platform, such as Claude Platform on AWS, omit `server.address`, `server.port` and `url.full`.

**When you need the cause of a failure,** read `error.type`, which names the failed request's error type, such as `rate_limit_error`. On API spans, `api_error` means that a failure inside the API ended the request or its stream without an error response.